A dog-walking service has a phone app and a server. Only the server holds the client assertion, the short-lived JWT that authenticates the service to `auth.claude.com`. The developer wonders how to split a Claude login between them.

This is a confidential client running Sign in with Claude (beta) on a device. The app starts the sign-in and puts the authorization values in the URL. It can't use a pushed authorization request, which keeps the values out of the browser, because that request needs the client assertion.

The app receives the callback and checks `state` and `iss`. It then sends four things to the back end: the code, the code verifier, `nonce` and the redirect URI. The back end does Steps 3 to 5: it exchanges the code, validates the ID token, and creates or links the account. It returns the session in the response body, not as a cookie.